**Sana from Workday: what the plugin is and what it contains**

Sana from Workday is a plugin in the Claude marketplace. Its listing describes its purpose this way: "Use Sana in Claude to get answers and take action in Workday without switching tools." A person working in Claude can ask about Workday information and can also act in Workday from the same place. The range of what is possible is not fixed, because capabilities depend on the organization's entitlements and configuration.

Access follows what Workday already allows. According to the listing, Sana uses only the Workday information that each person is allowed to see. The same permissions, approval chains, and business rules apply to every answer and to every action, so the claim covers both halves of the plugin's purpose.

The plugin is made up of skills, which are named sets of instructions with descriptions that say when each should be used. Sana from Workday includes five of them:

1. `using-workday-design`
2. `workday`
3. `workday-agent-dialogue`
4. `workday-onboard`
5. `workday-tools-only`

The skill named `workday` has the widest scope. It is described as a Workday HR assistant for any question about the user's employer, workforce, or HR. Its description also sets an order of operations: before the first Workday call, Claude is told to read the live `workday-agent-routing` skill. That routing skill is not one of the five included skills named above. The marketplace listing mentions it only within the `workday` skill's description.